**Code Review: A Managed Agents Webhook Handler in Python**

This Flask route, written with the Anthropic Python SDK, receives Claude Managed Agents webhooks and should notify a user when a session goes idle. `client` is an `anthropic.Anthropic()` instance, and `notify_user` is application code.

```python
@app.route("/webhook", methods=["POST"])
def webhook():
    event = client.beta.webhooks.unwrap(
        request.get_data(as_text=True),
        headers=dict(request.headers),
    )
    if event.data.type == "session.status_idle":
        session = client.beta.sessions.retrieve(event.data.session_id)
        notify_user(session)
    return "", 204
```

**Wrong event name.** `session.status_idle` comes from the server-sent events (SSE) stream. Webhook `data.type` values form their own namespace, where the idle notification is `session.status_idled`. The condition above never matches. The same trap exists for outcome grading: SSE uses `span.outcome_evaluation_end`, while webhooks use `session.outcome_evaluation_ended`. Keep SSE constants out of webhook handlers.

**No deduplication.** One event can reach an endpoint several times, so with the name fixed a user could be notified twice. All attempts share one top-level `event.id`, the same value as the `webhook-id` header. Record it and skip repeats.

**Fetching is right.** Retrieving the session is the correct habit, because the body is intentionally thin and deliveries can arrive out of order. If the notification must explain why the session idled, list the session's events for `stop_reason`; neither the payload nor the session object contains it.

The corrected branch, where `seen_event_ids` is the application's record of handled IDs:

```python
    if event.id in seen_event_ids:
        return "", 204
    seen_event_ids.add(event.id)

    if event.data.type == "session.status_idled":
        session = client.beta.sessions.retrieve(event.data.session_id)
        notify_user(session)
    return "", 204
```